On a Windows machine, code that relies on a Claude API sign-in made through the CLI should run in the same place where that sign-in happened. When the developer signed in from within Windows Subsystem for Linux (WSL), the code should be run in WSL so it can locate the sign-in. This setup arises because the `ant` CLI can be installed in WSL with `curl -fsSL https://platform.claude.com/install/ant.sh | sh`.